After a mid-preview disconnect in Claude Managed Agents (beta), the missing `event_delta` fragments are gone, but the finished reply can be recovered. Buffered events emitted during the gap, including the `agent.message` that would have closed the preview, are kept in the event history. A client gets them by opening the stream again and listing that history. These two actions together are the reconnect procedure.